**Q: We're on Claude Platform on AWS. Is Managed Agents a Claude API exclusive, and what beta header goes with it?**

It isn't exclusive. Claude Managed Agents is supported on both the Claude API and Claude Platform on AWS, and it has beta status on each of them. The beta header value is:

```text
managed-agents-2026-04-01
```

If you plan to host the sandboxes yourself, you use a `self_hosted` environment, which is served by prebuilt workers. Those include the `ant` CLI commands `ant beta:worker poll`, which claims work items from the environment's queue, and `ant beta:worker run`, which handles one claimed session and exits. SDK workers exist for TypeScript, Python and Go.